**Cache reads and Message Batches under Claude API growth caps**

A developer who sharply increases work sent through the Message Batches API is using an API that falls outside the Claude API's cap on usage growth. Cache reads are likewise left out when that cap measures how quickly an organization's token usage on a model is rising. Anthropic stated both exclusions in the changelog entry that introduced the cap, which is known as a ramp limit.